**Building a progress count for a Managed Agents workflow run**

A progress display for a Claude Managed Agents (beta) workflow run can tick off each run thread as it completes, though it cannot show what each one returned to the workflow, because no event records that result. The completion signal is available on the session-level stream, the primary thread, at `/v1/sessions/{session_id}/events/stream`. Mark a run thread as finished when that stream delivers its `session.thread_status_terminated` event.